Scrolling through thousands of mixed events by eye, an engineer at a moving-company marketplace tries to work out what an exposed Claude credential was used to read. The Compliance API's Activity Feed can narrow the search in two stages.

First, scope the query to Compliance API access:

```text
GET /v1/compliance/activities?activity_types[]=compliance_api_accessed
```

Second, filter the returned activities in the client, keeping those whose `actor.type` is `api_actor` and whose `actor.api_key_id` matches the compromised key. In Python, with `activities` holding the parsed results and `leaked_id` the key's ID:

```python
hits = [
    a for a in activities
    if a["actor"]["type"] == "api_actor"
    and a["actor"]["api_key_id"] == leaked_id
]
```

The list can be incomplete. Some Compliance API calls, successful ones among them, leave no activity in the feed, so an empty `hits` does not prove that the key was idle.